**Role review: "IT Support" on a Claude Enterprise plan**

*Proposed custom role, Permissions tab:* Identity & Access at "Can manage," Privacy at "Can manage." *Stated purpose:* let support staff look up group definitions, check model access, and read data retention settings.

**Comment 1: lower Identity & Access to "Can view."** The Groups, Roles, and Models (default model and model access) pages in organization settings open at either View or Manage. View already shows group and role definitions, SSO and SAML configuration, verified domains, domain memberships, the IP allowlist, session settings, and provisioning settings. Manage would let support staff edit SSO, manage domains, change the IP allowlist and session settings, create and edit groups and roles, and configure provisioning. None of that is in the stated purpose.

**Comment 2: Manage here lets the role expand itself.** A role with Identity & Access at "Can manage" can edit its own role definition and can turn on Owner access (beta), the permission that grants all of an Owner's admin permissions. Members who hold it can widen their own access, so it should be reserved for trusted security and IT administrators.

**Comment 3: lower Privacy to "Can view."** Both levels open the Data and privacy page. View displays data retention, export configuration, sharing, geolocation, the US-only inference setting, and encryption-key status. Manage adds editing retention periods, running data exports, changing sharing settings, and configuring geolocation, US-only inference, and encryption.

**Result:** approve with both areas at "Can view." Support staff need their member role set to "Custom" for the permissions to apply.